The `ant beta:organization` prefix starts every Claude Admin API command in the `ant` CLI. Sub-resources are appended with colons, so the members of a workspace are reached through `:workspaces:members`. Names that contain an underscore in the Python SDK are written with a hyphen in the CLI: `api_keys` becomes `:api-keys`, `rate_limits` becomes `:rate-limits` and `service_accounts` becomes `:service-accounts`. The operation follows after a space.

```bash
ant beta:organization:api-keys list
ant beta:organization:rate-limits list
ant beta:organization:workspaces:rate-limits list
```